**Q: Ctrl-C hangs my async Python MCP client at the prompt. How does the tutorial client handle shutdown?**

The hang occurs when `input()` runs on a worker thread, because Python waits for that blocked thread. The Model Context Protocol (MCP) Python client tutorial makes Ctrl-C exit at once by setting the signal handler before starting the program:

```python
if __name__ == "__main__":
    signal.signal(signal.SIGINT, signal.SIG_DFL)
    asyncio.run(main())
```

Ordinary shutdown goes through `cleanup()`, which closes the `AsyncExitStack` that keeps the server connection open:

```python
async def cleanup(self):
    """Clean up resources"""
    await self.exit_stack.aclose()
```

`main()` calls `await client.cleanup()` in a `finally` block, so it also runs after an error. That call closes the connection and shuts down the server subprocess.